A backend developer at a logistics startup has been reading through the Claude Agent SDK for Python on GitHub. She wants to know whether anything in the project checks it against the live service, since passing tests against stand-ins would not tell her how it behaves in real use.

The place to look is the `e2e-tests/` directory of the anthropics/claude-agent-sdk-python repository. It holds the project's end-to-end tests, and its README is titled "End-to-End Tests for Claude Code SDK". These tests run against the actual Claude API, and their stated purpose is "to verify real-world functionality." Because the calls are real, she needs a valid Anthropic API key to run them herself, and the runs incur costs under her Anthropic pricing plan.